**Q: If we lock down Claude Code centrally the way Anthropic's regulated-enterprise example does, I assume a developer can't loosen the permissions with a CLI flag or a project file?**

Correct. The example in Anthropic's AI-native SDLC playbook is a managed settings file that the platform team deploys via MDM or the admin console, and engineers cannot edit or override it. Its permission keys:

```json
{
  "permissions": {
    "deny": [ "Read(.env*)", "Read(./secrets/**)", "WebFetch", "Bash(curl *)", "Bash(wget *)" ],
    "allow": [ "Bash(git *)", "Bash(make build)", "Bash(make test)", "Bash(make lint)" ],
    "disableBypassPermissionsMode": "disable"
  },
  "allowManagedPermissionRulesOnly": true
}
```

`disableBypassPermissionsMode` together with `allowManagedPermissionRulesOnly` means no engineer, project file or command-line flag can widen the rules. The deny list keeps secrets out of the agent's context and blocks arbitrary network egress through tools. The allow list pre-approves the safe inner loop so that the denials don't turn into prompt fatigue.